A college career advisor, Daniel, wants to recommend one AI resource to students who ask him both about studying and about planning their working lives. Before he does, he needs to know which topics it covers and in what order.

The Claude Academy course AI Fluency for Students addresses both needs. It begins with the 4D Framework, the framework that the course presents first. It then explores two uses of AI: as a learning partner and as a career planning tool. It closes with a discussion of what it means to be "the human in the loop."

Daniel can tell students that the career planning material comes after the 4D Framework and sits alongside the material on learning. The video in the opening lesson, "Welcome to AI Fluency for students," outlines this same sequence.